**Writing error handling for environment updates in the Claude API. Several failures share HTTP 400, so how do I tell them apart?**

Read `error.details.error_code` in the response body. That is where the beta Update Environment method (`POST /v1/environments/{environment_id}`) puts its specific error codes. Four of them use HTTP 400: `claude_code_key_creator_not_member`, `organization_on_hold`, `environment_archived` (an archived environment cannot be updated) and `invalid_config_type_change` (`config.type` differs from the stored type). One uses HTTP 403: `environment_update_disabled`, returned when Anthropic has turned off environment updates for the organization. Keep a fallback branch as well, because this method, like any Claude API method, can also return the general HTTP errors.